To turn an arriving insurance document into something usable, Claude identifies its type in less than a second, pulls out the date, amount, party and policy, and marks the tasks left for a person. An underwriting submission is read as well, with the risk structured and presented to the underwriter on an exception basis. Anthropic's case study places this work in the document intelligence layer of Assure, the orchestration platform built by DXC Technology.